`rejecting the malformed poll response`, appearing in a `Poll failed` log line, means that a Claude Code self-hosted runner polled for work and received a response whose body isn't the JSON the queue is expected to return. One cause is an intercepting proxy or a captive portal answering with its own page. If the runner connects through a proxy, configure the proxy to pass responses from `api.anthropic.com` through unaltered. Self-hosted runners run cloud sessions inside your network and are in public beta on Team and Enterprise plans.